**Okay, so Gmail is connected to Claude and switched on in my chat, and I'm staring at an empty box. What sort of thing do people type?**

Ordinary requests work with the Gmail connector. You can ask a question that your email answers, such as "What did Sarah say about the project deadline?", or have Claude look something up, as in "Find emails about the Q4 budget review". Writing requests are fine too: "Draft an email to the sales team about next week's review".

The first answer doesn't have to be the end. In the same conversation, you can ask Claude for more detail, have it find related threads, or get a summary of a longer exchange.